Take a multiagent Claude Managed Agents session in which a research subagent drafts a long summary and the interface should show it forming. Enabling live previews (incremental text events) on the session-level stream will not display it, since previews from a child thread are never copied there. The application needs a further connection, plus its own accumulator to collect that connection's fragments, separate from the one serving the session stream. That further connection is the subagent's thread stream, `GET /v1/sessions/{sid}/threads/{tid}/stream`, opened with `event_deltas[]`.